A 42% increase in positive human feedback was what one learning platform reported observing after it implemented Claude with tool use, the feature connecting Claude to external tools and APIs. By the same account, integrating the tools took just a few days, and Claude then powered live voice-enabled AI tutoring sessions. These claims appeared in Anthropic's May 30, 2024 Claude 3 tool use announcement and came from StudyFetch's CTO and Co-Founder, Ryan Trattner.